`messages.create` in the `anthropic` Python SDK sends a request to the Claude Messages API. A basic call passes `model`, `max_tokens` and a `messages` list:

```python
import anthropic

message = anthropic.Anthropic().messages.create(
    model="claude-opus-5-6",
    max_tokens=1024,
    messages=[{"role": "user", "content": "Hello, Claude"}],
)
print(message)
```

This example addresses Claude Opus 5.6. Each message has a `role` and a `content` field. Here `content` is a string, but a request can also supply it as an array of blocks.